Farah manages a team of twelve and wants everyone to skip the instruction files in legacy packages by default. A developer worries that adding his own personal list will wipe out hers, and another asks whether a pattern could silence the company-wide instructions.

Claude Code's `claudeMdExcludes` setting, which keeps matching `CLAUDE.md` files from loading, can be set at any settings scope: user, project, local, or managed. The arrays merge across scopes. Farah can set `"**/packages/legacy-*/**"` as a project-level default, and the developer can add `"**/packages/web/**"` in his `.claude/settings.local.json`. Both patterns apply to his sessions.

The answer to the second question is no. If the organization deploys a managed `CLAUDE.md` file, a pattern that matches it does not skip it, whichever scope the pattern comes from.